**Copy first, upgrade second**

A file that an agent wrote in a session you later deleted may still be on the cluster, and it may not be there after your next upgrade. In a Kubernetes install of self-hosted Claude Managed Agents, the safe order is to retrieve needed files and only then upgrade, since the removal is permanent. The warning applies when you upgrade from one of the earlier releases that keep the volumes of deleted sessions.